For releases 2.1.126–2.1.128, Claude Code automatically used a gateway's `/v1/models` endpoint to discover models for the `/model` picker. That changed in 2.1.129, when the discovery stopped being automatic and became something a user has to turn on. Anyone who wants the picker to show the gateway's models now sets `CLAUDE_CODE_ENABLE_GATEWAY_MODEL_DISCOVERY=1`.